A newly hired marketing coordinator at a furniture retailer is told to use an AI assistant for her daily writing, and she wants one place to learn how to ask it for things properly, from the basics up to harder projects. Anthropic's article "Best practices for prompt engineering for 2026" fits that need. It was published on claude.com on November 10, 2025, and it collected the prompting practices of the team behind Claude.

The article was ordered by difficulty. It started with simple core habits that a reader could use the same day, such as being explicit and providing context, and then scaled up to advanced methods for complex projects, such as starting the model's response for it. The coordinator can read the core habits first, apply them to product descriptions and emails, and return to the advanced methods when a larger project calls for them.